**Am I right that PanOS MCP can be used just to look at a firewall, and that changes can be staged before they're committed?**

Yes on both counts, going by its listing. PanOS MCP is the Claude marketplace plugin for Palo Alto Networks PA-Series firewalls and Panorama, and the listing states that it "Supports staged commits and read-only inspection." Read-only inspection fits the many listed tools whose names begin with `get_`, such as `get_security_rules` and `get_interfaces`. The plugin is not limited to reading, though: the listing also includes `add_static_route` and `delete_static_route`, whose names describe adding and removing routes.